Priya, a backend developer, set up Anthropic credentials on her Mac months ago. She has now moved to a Windows laptop and can't remember where those saved sign-in settings were kept on disk.

What she is looking for is an Anthropic profile. Claude Code defines a profile as a named credential configuration file, and it lives in the Anthropic configuration directory. The default location of that directory depends on the operating system:

- macOS and Linux: `~/.config/anthropic`
- Windows: `%APPDATA%\Anthropic`

On her old Mac, then, the profiles sit under `~/.config/anthropic`, and on the new laptop the default place is `%APPDATA%\Anthropic`. Claude Code can take its credential from a profile in that directory, except in bare mode, Claude Desktop and cloud sessions, where profiles aren't read.